`commands/` is a directory in a Claude Code plugin, located under the plugin root (the plugin's own top-level directory). It holds flat Markdown files, which are the older form of skills. For a new plugin, use `skills/` instead. That directory is organized differently: rather than flat files, it contains one directory per skill, each with a `SKILL.md` file inside, as in `skills/hello/SKILL.md`.